On Monday, Claude Code edited a generated stylesheet in Lena's online bike shop instead of the file it is built from. Lena, a freelance front-end developer, corrected it in the conversation. On Thursday, in a fresh session, the same thing happened, and she wondered whether to keep repeating herself or write down every slip the agent ever makes.

A working rule settles this: when Claude makes a mistake twice, the correction goes into CLAUDE.md. That is the context file in the repo that Claude reads at the start of every session. Thursday's edit was the second occurrence, so Lena adds a bullet:

```markdown
## Things Claude gets wrong
- Do not edit the generated stylesheet; change the file it is built from.
```

She commits the change, which records the correction in Git history, and checks that the file is still under a page.